A React developer at a museum is embedding Zoom calls for remote gallery tours. His component re-renders often, and he asks where to keep the meeting object so it is not rebuilt each time.

The basic React pattern in the partner-built Zoom plugin's Component View skill (anthropics/knowledge-work-plugins) holds the Zoom Meeting SDK Web client in a `useRef` and creates it once, in a `useEffect` with an empty dependency array. The skill says to create the client once, not on every render. The type comes from `ReturnType<typeof ZoomMtgEmbedded.createClient>`.

```tsx
import ZoomMtgEmbedded from '@zoom/meetingsdk/embedded';

type ZoomClient = ReturnType<typeof ZoomMtgEmbedded.createClient>;

// inside the component
const clientRef = useRef<ZoomClient | null>(null);
const containerRef = useRef<HTMLDivElement>(null);

useEffect(() => {
  if (!clientRef.current) {
    clientRef.current = ZoomMtgEmbedded.createClient();
  }
}, []);
```

The second ref points to the container div for the meeting UI:

```tsx
<div
  ref={containerRef}
  style={{ width: '100%', height: '500px' }}
/>
```